**Cursor-based pagination on `GET /v0.1/servers`**

`GET /v0.1/servers` in the MCP Registry REST API (in preview) supports cursor-based pagination. The first page is requested with a `limit` query parameter:

```bash
curl "https://registry.modelcontextprotocol.io/v0.1/servers?limit=100"
```

The response contains a `servers` array and a `metadata` object with `count` and `nextCursor`. If `nextCursor` is `com.example/my-server:1.0.0`, the following page is fetched by sending that value as the `cursor` query parameter:

```bash
curl "https://registry.modelcontextprotocol.io/v0.1/servers?limit=100&cursor=com.example/my-server:1.0.0"
```